`custom_id` values must be unique within a Message Batch, with no two requests sharing one. The Message Batches API gives no guarantee about the order of results, so this identifier is what links a result to the request that produced it. Meaningful values make the matching easy. The Python SDK request below names the product that it describes.

```python
from anthropic.types.message_create_params import MessageCreateParamsNonStreaming
from anthropic.types.messages.batch_create_params import Request

request = Request(
    custom_id="description-blue-kettle",
    params=MessageCreateParamsNonStreaming(
        model="claude-opus-5-6",
        max_tokens=1024,
        messages=[
            {"role": "user", "content": "Write a product description for a blue kettle."}
        ],
    ),
)
```